**Q: One configuration in my sweep came out cheaper and quicker to start responding, but I suspect it was just hitting a warm prompt cache while the other ran cold. Is that a real concern?**

Yes. The audit checklist in Anthropic's eval-audit-and-sweep skill describes this case: when one configuration gets warm-cache pricing and latency while another runs cold, the differences in cost and time-to-first-token are partly an artifact of run order or cache configuration, not model quality. If any arm (any configuration in the comparison) benefits from prompt caching, the checklist says to record cache-read tokens per trial and report the cache-hit rate per arm. It tells Claude to flag any comparison where those hit rates differ materially.